**Why a sharing option may be missing for a Cowork artifact**

When a member of an organization cannot find a particular sharing option on a live artifact in Cowork, the organization may have switched it off. Options disabled that way stopped appearing on 2026-09-02, while Unshare and Copy link stayed available on artifacts shared earlier. Claude Desktop v1.44121.1 introduced this behavior by tying live artifact sharing to the organization's sharing policies and Artifacts setting.